**One named package of access for Claude in Slack**

Marisol runs operations for a small game studio. Her build team wants Claude in its Slack channel to work with two code repositories and a few web domains, and she has been tracking that wish list in a spreadsheet.

What she is describing is a Claude Tag Bundle. A Bundle is a named set of access that Claude can use in a Slack channel or a Slack workspace. It holds five kinds of things: connectors, Plugins, repositories, credentials, and domains. The repositories and domains on her spreadsheet therefore belong together under one Bundle name.

Marisol can create and edit the Bundle in claude.ai or through the Claude API, where the Claude Tag endpoints are part of the beta organization API. Changing its connectors or deleting it is possible only in claude.ai.